An engineer on a garden-planning app that uses Claude Models on Google Cloud (Google managed) is switching to a new bucket. His automation's Console Admin API key handles member changes, because an admin turned on **Allow API keys to perform sensitive actions**, and he assumes that it can handle this change too.

It can't. The `data_controls` requests, which set encryption keys or buckets, stay closed to a Console Admin API key because it doesn't belong to a user or service account.

```
POST https://api.anthropic.com/v1/organizations/providers/google/projects/{project_number}/data_controls
POST /v1/user_profiles/{user_profile_id}/providers/google/data_controls
```

He should use an access token. The first request needs the `org:admin` scope; the second, for one user profile, needs `user:developer` or `workspace:developer` instead. For a tool that takes only an API key, the option is a personal key or service account key scoped to the organization.